**Four knobs, and what turning each one changes in Claude Managed Agents**

Developers configuring Claude Managed Agents often expect a setting to shift the product's status. This sheet takes four choices in turn. The agent toolset mentioned below is the collection of built-in tools, from `bash` to `web_search`, that Claude can use by itself in a session.

**The model.** Swapping `claude-sonnet-5-6` for `claude-opus-5-6`, or for any other supported model, leaves the release status alone. The toolset is beta whichever model runs.

**The platform.** Beta status holds on all three: the Claude API, Claude Platform on AWS and Amazon Bedrock. What the platform does affect is the tool list. Amazon Bedrock is the only one marked as missing web fetch and web search. Claude Platform on AWS is grouped with the Claude API and carries no such note.

**The sub-features in use.** Trimming an agent down to a few tools, or using a different part of the product, has no effect on HIPAA status. Managed Agents is "Not eligible" for HIPAA, and the status spans every sub-feature, the toolset among them.

**The hosting.** This is the one choice that touches zero data retention (ZDR). Managed Agents and its toolset are not ZDR eligible as a rule, and the sole exception is self-hosted Managed Agents under Legacy ZDR. Self-hosting without Legacy ZDR does not meet the exception as worded.

| Choice | Can affect |
| --- | --- |
| Model | Not the beta status |
| Platform | Availability of `web_fetch` and `web_search` |
| Sub-features | Not the HIPAA status |
| Hosting | ZDR, only when self-hosted under Legacy ZDR |